`--dry-run` is a flag that an Agent Skill script can offer for destructive or stateful operations. It lets the agent preview what will happen. A related consideration, safe defaults, asks the skill author to decide whether destructive operations should require an explicit confirmation flag such as `--confirm` or `--force`, or some other safeguard appropriate to the level of risk.